The value `2026-10-21` appears in Anthropic's sample curl call for retrieving an organization member through the Claude API. It travels in a header on the Get User request, `GET /v1/organizations/users/{user_id}`. The header that carries it is `anthropic-version`, whose type is string. Get User lists this header as optional, even though the sample sends it.

```bash
curl https://api.anthropic.com/v1/organizations/users/$USER_ID \
    -H 'anthropic-version: 2026-10-21' \
    -H "Authorization: Bearer $ANTHROPIC_API_KEY"
```